A nightly script written by Tomás, a site reliability engineer, compares each Claude model's scheduled end date with today's date and marks the model "gone" on the team dashboard once the date has passed. This morning it flagged a model that the Claude API still reports as `deprecated`.

The script tests the wrong field. In the response of List Models (beta, `GET /v1/models`), `retires_at` is only the currently scheduled retirement date. When it lies in the past on a `deprecated` model, the retirement is overdue; it has not happened yet. The retirement signal is `lifecycle`, whose value is `active`, `deprecated` or `retired`.

Tomás changes the check to `lifecycle` being `retired`. He also adds the `lifecycle[]` query parameter, because retired models are listed only when `retired` is requested explicitly.

```bash
curl -g "https://api.anthropic.com/v1/models?lifecycle[]=retired" \
    -H 'anthropic-version: 2026-10-21' \
    -H "Authorization: Bearer $ANTHROPIC_API_KEY"
```